To trace which of its scripts calls what, a comic-book lettering studio has been appending a line to a text file around every Claude request. Scripts that skip the wrapper leave no trace, and the developer wonders whether Google Cloud can record the calls itself.

Claude Models on Google Cloud (Anthropic managed) runs as the `claude.googleapis.com` service, which has two audit log types: Data Access and Admin Activity. Data Access is the default, so a route uses it unless that route is specifically assigned the other type. It applies to the Messages, message batches, models, files and skills routes, including `POST /v1/messages`, `POST /v1/files` and `DELETE /v1/skills/{skill_id}`. Creating or deleting one of these resources is therefore still classed as Data Access, not Admin Activity.

Data Access logs have to be turned on. The developer enables them as part of monitoring and logging setup before retiring the text file.